Leaving the admin profile active after Admin API work means that `ant` CLI commands on Claude Platform can keep running as an admin, in other shells too. If the profile you signed in under is the only one you have, there is nothing to switch to, so run `ant auth logout --all`. Be aware that it deletes all profiles and credentials and revokes their tokens on the server. Otherwise, reactivate the earlier profile, the one starred in the `ant profile list` output before sign-in. For a profile named `default`, the command is `ant profile activate default`.